A biotech startup's operations manager, who doubles as IT, is staring at a blank server form and doesn't know what Box expects in each box. Her all-Mac team uses Claude Desktop on third-party inference.

The form is the managed MCP server entry in the Enterprise Admin Console. For Box she fills it in as follows:

- **Name:** `Box`
- **Transport:** **Streamable HTTP**
- **URL:** `https://mcp.box.com`
- **OAuth:** **Bring your own client**
- **Client ID:** the one generated in the Box Admin Console
- **Client secret helper script:** the full path of the script that prints the secret on each device, such as `/opt/corp/bin/box-mcp-secret`
- **Authorization server:** `["https://api.box.com"]`

She then clicks **Save changes**. Note that the authorization server is a different host from the URL. A mixed macOS and Windows fleet would need two entries, `Box-macOS` and `Box-Windows`.